A 12-second 1080p job that should cost 252cr (12s × 21cr/s, from the registry's `per_second × duration`) can occasionally show 480cr instead. The higher number comes from a legacy formula, `(duration/5) × 200`, which the BFF runtime sometimes uses while the registry cache is cold. Running `quickdesign video status seedance <reqId>` reveals the job's actual `token_cost` for comparison with the registry compute. The QuickDesign skill (quickdesign plugin, anthropics/claude-plugins-community) records this as a known BFF bug, not a CLI bug, affecting Seedance 2.0 Reference-to-Video.